Turning a bug report or an assigned ticket into an open pull request takes planning, code and tests. In Cosmos by Harness, agents handle that sequence: after the user assigns the ticket or reports the bug, they plan the change, write the code along with its tests, and finish by opening the pull request. The product's Claude Marketplace listing calls this capability "Ticket to pull request".